Three places in Slack can be affected when an organization restricts Claude to a list of approved channels. Channels that are in use have Claude turned off, which is why the approved ones need Claude switched on before anything else happens. Group direct messages have it turned off as well. A channel shared across an Enterprise Grid might have it turned off even though it was approved. All three effects come from turning Claude Tag off by default, a procedure that uses the Enterprise-only Claude Tag API (beta).